Through Workload Identity Federation, a token from the developer's identity provider can serve as the credential for a back end's requests to `auth.claude.com`. This applies to products that use Claude Platform OAuth, which is in beta. The identity provider issues the token to the back end, and any OpenID Connect issuer works. Anthropic also offers guides for common identity providers.